**How a call is shaped in `anthropic-sdk-rust`**

To reach an endpoint from Rust, pick the resource first and the action second, pass one params struct, then await. The awaited result has the type that belongs to that particular method, for example `Page<ModelInfo>` when listing models. The Anthropic Rust SDK expresses the resource step as an accessor on the client: messages sit under `client.messages()`, models under `client.models()`, files under `client.files()`, skills under `client.skills()`, user profiles under `client.user_profiles()`, and organization methods under `client.organization()`.

```rust
// params: ModelListParams
client.models().list(params).await // Page<ModelInfo>
```